`display: "titles"` and the `thinking-token-count-2026-05-13` beta header are the two Claude API options for showing progress while Claude Opus 5.6 or Claude Sonnet 5.6 thinks, given that summaries from these models arrive only after the reasoning ends. They answer different questions. Thinking titles are requested in place of summaries and tell the user what Claude is working on. The header, a beta feature, streams an estimated token count that tells the user how much thinking has happened so far.